You have `data.csv` on your laptop and want a Claude Managed Agents (beta) agent to work with it. Open the file for binary reading with mode `"rb"` and upload it, which gives you a file object with an `id`. Uploading alone does not place it in a session; the mount happens when the session is created. In Python, the upload is `client.beta.files.upload` and the mount is the `resources` argument.

```python
with open("data.csv", "rb") as f:
    file = client.beta.files.upload(file=f)

session = client.beta.sessions.create(
    agent={"type": "agent", "id": agent.id, "version": agent.version},
    environment_id=environment.id,
    async_tools={"type": "enabled"},
    resources=[{"type": "file", "file_id": file.id, "mount_path": "/data.csv"}],
)
```